Three code-review agents called Reuse, Quality and Efficiency work in parallel on a VillageSQL (MySQL) extension under construction, and a CTO critic checklist audit also examines it. Scaffold generation from GitHub templates, CMake build configuration and automated test execution are covered by the same workflow. That workflow is run by `vsql-extension-builder`, a skill in the Claude marketplace plugin VillageSQL Skills.